Six numbered provisions of ICH Good Clinical Practice (ICH GCP) are cited for handling protocol deviations: 4.5.1, 4.5.2 and 4.5.3 under Compliance with Protocol (4.5), 5.1.1 under Quality Assurance and Quality Control (5.1), and 5.20.1 and 5.20.2 under Noncompliance (5.20). The list belongs to the customizable example text for "Protocol Deviations" (10.1.10) in `FDA-Clinical-Protocol-Template.md`, which is an asset of the clinical-trial-protocol skill in Anthropic's anthropics/healthcare repository.